**Q: Data controls API calls for an EFS customer's bucket settings return 404. Also unsure I'm authenticating properly. Ideas?**

Start with the credential. To update an end customer's key and bucket settings for Enterprise Frontier Safeguards (EFS, in beta) on Claude Models on Google Cloud (Google managed), you use the access token of a user or a service account that has the admin role in your platform's Anthropic organization. The data controls API, which sets these values on the end customer's user profile, is itself in beta.

For the 404 error, ask your Anthropic account team. They are also the people to ask for the full steps before you set up an end customer who holds their own key and bucket.